The marketplace naming rule is what makes a repeated Create a plugin call informative in the Claude Platform Plugins API. A marketplace normally holds only one plugin with a given name. After a `5xx` or a lost response, send the create again and let the reply serve as the check. If it succeeds, the first attempt almost certainly stored nothing, and you carry on with the response you just received.